`platform_workspace_anthropic_human_review_updated` is a Claude Compliance API activity recording that a workspace's Anthropic human review setting was turned on or off. `workspace_id` identifies the workspace. Two optional, nullable booleans capture the change: `previous_value` is whether the setting was enabled immediately before it, and `current_value` is whether it is enabled immediately after. This excerpt shows the setting being enabled:

```json
{
  "type": "platform_workspace_anthropic_human_review_updated",
  "workspace_id": "wrkspc_01HX...",
  "previous_value": false,
  "current_value": true
}
```